**The compiler can't find `AnthropicClient` in my C# project. What am I missing?**

Check two things: the package reference and the `using` line. The official C# SDK for the Claude API ships as a package called simply `Anthropic`, and this command adds it to your project:

```bash
dotnet add package Anthropic
```

After that, import the namespace of the same name, which is where `AnthropicClient` lives:

```csharp
using Anthropic;

AnthropicClient client = new();
```

Request and response types such as `MessageCreateParams` and `TextBlock` sit in a separate namespace, so add `using Anthropic.Models.Messages;` when you start sending messages. Clients for Bedrock, Vertex, Foundry and AWS come in separate NuGet packages.